# Questions and answers: what a Slack guest can do with Claude Tag under Channel only

These answers cover channels where the Claude Tag setting **How should Claude work in channels with guests** is **Channel only** and the **New** Claude Tag version answers.

**Can a guest talk to Claude?**
Yes. Claude answers a guest who mentions `@Claude` or who replies in a thread that Claude is part of.

**Is there an exception?**
One concerns threads that were underway before the first guest joined. Such a conversation loses its full access, and the next message from a workspace member starts it over with channel-only access. A guest who posts there ahead of any member gets the notice used under **Restrict** instead of a reply.

**Can a guest approve a tool or permission request?**
No. If a guest clicks approve, nothing is granted. Restarting, muting, forking and stopping the session are also closed to guests.

**Which tools can a guest have Claude use?**
The connectors and repositories that still apply while a guest is present. Bundles, connections, repositories and instructions that come from the workspace or the organization are unavailable. A bundle attached directly to the channel, a connection set directly on the channel, and the channel's own instructions remain in force.

**Can a guest reach Claude's memory?**
A guest can reach the channel's own notes, which are the only memory Claude has while a guest is present. Claude can read those notes, repeat them and change them at a guest's request, so admins should regard them as visible to guests. Workspace notes can't be read or saved during that time.